In Anthropic's Compliance API, the field named `purview_sensitivity_labels` reports the sensitivity labels that a file had at upload. These are the classifications, such as Confidential, that organizations apply with Microsoft Purview Information Protection, and they are also called MIP labels. The field covers Word, Excel, PowerPoint, and PDF files that members upload to a chat or project. It is in beta for Claude Enterprise organizations. Not every organization gets labels: those on a HIPAA-ready Enterprise plan or with zero data retention are among the exceptions.